**`sandbox.enabled` with a sandboxed corporate launcher**

Setting `sandbox.enabled` to `false` turns off Claude Code's own sandbox. It belongs in the device's Claude Code managed settings when a corporate launcher on macOS starts Claude Code for Claude Desktop on 3P inside the organization's sandbox, for example a `sandbox-exec` profile.

```json
{ "sandbox": { "enabled": false } }
```

Leaving it out can make shell commands fail with `sandbox_apply: Operation not permitted`. Warning: once it is set, the organization's sandbox is the only thing that confines shell commands. Every Claude Code session on the device follows the setting, so a session started without the launcher runs with no sandbox.